Two game developers, Lars and Mei, added the same plugin catalog, named `_internal`, to Claude Code. Lars saw a success message. Mei got `Cannot add marketplace "_internal": Claude Code cannot install plugins from a marketplace with this name`. They suspected that something was wrong with Mei's machine.

A version difference can explain it. A marketplace is a plugin catalog, and its name must be valid as the part after `@` in a plugin id, which means starting with a letter or digit. `_internal` breaks that rule. Before v2.1.295, Claude Code reported this add as successful; from that version on, it refuses the add and registers nothing. A success message on an earlier version is therefore no sign that the name is valid. The owner should change `name` in `marketplace.json`, for example to `internal-tools`, and both developers should add the marketplace again.